**Checking which directory connectors are blocked**

To see the blocks an organization has placed on directory connectors, starting with the block set most recently, a client of the beta Claude API calls `GET /v1/organizations/connector_request_blocks`, the List Connector Request Blocks endpoint. For the block on a single directory connector, the client appends that connector's ID:

```
GET /v1/organizations/connector_request_blocks/{directory_connector_id}
```

That second form is known as Get Connector Request Block.